**`toolset_name` on computer use and browser use tool results**

`toolset_name` identifies the toolset, `"computer"` or `"browser"`, on a `tool_use` block that calls a member of Claude's computer use or browser use toolset. The field is also required on the way back. The `tool_result` answering such a block has to carry the identical `toolset_name` value, and the Claude API rejects a member result in which the field is missing.